The claude.ai URL of an upgraded project contains its ID, in the part after `/project/` and before any question mark. An upgraded project is the project in the new projects experience that is created when a classic project is upgraded, and no field links its ID to the classic ID. The ID for the beta project tag endpoints can also come from the spend CSV export, the Claude Enterprise Analytics API, or the Compliance API.